A restaurant line cook looks back over his week and finds mistakes. Tuesday's lunch was entered twice, a run was recorded with the wrong length, a check-in is still unanswered, and his saved chili recipe is out of date.

He can repair these from Claude with the Levels connector, which works with his data in Levels, the service that joins a continuous glucose monitor, food logs and lab results. The connector lets a user edit or delete any Log, meaning a recorded entry such as a meal or exercise. So he deletes the duplicate lunch and edits the run. It also lets him answer check-ins and manage saved foods and recipes, which covers the open check-in and the chili. When new blood work comes back, he can add those lab results from the chat as well.